Priya maintains a small image-parsing library in her spare time. She has heard that Anthropic reports the security bugs it finds with Claude to open-source maintainers, and she wants to know how many days are on the clock if such a report reaches her. She remembers a figure of 90 days.

That figure is the one being replaced. In an announcement titled "Updating our coordinated vulnerability disclosure policy timelines," Anthropic said it is shortening its vulnerability disclosure window from 90 days. The new length depends on severity. High- and critical-severity issues get 30 days, and all other issues get 45 days. If a flaw in Priya's library were rated critical or high, the 30-day window would apply. For any other rating, she would plan around 45 days.